The Anthropic Java SDK is the Java library for calling the Claude API. Its scope covers the Claude API itself, along with tool use through annotated classes, which is a beta capability. One piece is missing: the Agent SDK is not yet available for Java. A Java project can therefore send requests to Claude and define tools as annotated classes in beta, but it has no Java edition of the Agent SDK to import.